"It just starts doing things," a dispatcher wrote about the chat agent in a bike-share operations tool. It launches its first lookup without a word and then runs through station queries quietly. The developer's instinct is to rewrite the system prompt.

Claude Fable 5.2 does sometimes write little user-facing text across long runs of tool calls, and it may make its first call unannounced. Before touching the prompt, though, confirm that the client receives the model's progress updates, which report its findings and its next step. On the Claude API these come as `thinking` blocks whose text is empty at the default `thinking.display` of `"omitted"`. Use `"summarized"`, or `"updates"` (beta, `thinking-display-updates-2026-08-18` header), and render the non-empty blocks.

Frequent updates matter most in interactive settings, such as a dispatcher waiting at a screen.